Running a setup script twice for Enterprise Frontier Safeguards (beta) customer-owned storage can mean trying to register a bucket that your organization has registered before. The `id` you need belongs to the existing External Storage, the record Anthropic keeps of that bucket, and this Admin API call lets you find it:

```
GET /v1/organizations/external_storage
```

You can recognize the situation by the failed registration's `error.details.error_code`, which is `storage_already_registered`.